**Q: What are the steps to get my plugin into my organization's library in Claude?**

On a Team or Enterprise plan, for a plugin you uploaded or created:

1. Go to Customize > Plugins.
2. Open the plugin.
3. Click "Publish to org."
4. If your organization requires review before publishing, pick how you'd like the plugin offered: Available to install, Installed by default, or Required. You can add release notes for the reviewer, though they're optional. Then submit.

The fourth step applies only where review is required, and your choice there is a proposal that the reviewer can change. Once the plugin is published, your organization manages it.